**We've run a book for years without AI. What does Anthropic say actually changes in a PM's day if we bring in Claude?**

Anthropic's guide "The AI Investment Firm" names a two-part outcome for portfolio management and deals. First, portfolio managers and deal partners spend the first hour of the day on the top-ranked positions and companies in the morning brief, the one-page summary of market updates that an overnight scheduled task ranks by position size and move. Second, Claude answers scenario questions in the analyst's model, such as what happens with "exit at 9x in year four." That outcome is Anthropic's own description of how the workflow plays out.